**`ant beta:sessions retrieve` as the gate before deleting a volume**

`ant beta:sessions retrieve` confirms that a self-hosted Claude Managed Agents session is really deleted before its leftover volume on Kubernetes is freed by hand. It needs the server's port forwarded and `ANTHROPIC_API_KEY` set to the server API key.

```bash
ant --base-url http://127.0.0.1:8400 beta:sessions retrieve --session-id <session-id>
```

Continue only on `404 Not Found` with `Session not found`; a printed session means stop. Next, delete the object that owns the volume, using `sandboxclaims` outside GKE. The files go too, unless the reclaim policy is `Retain`.

```bash
kubectl -n cma delete sandboxes -l anthropic.com/session-id=<session-id>
```